While browsing public plugins in Claude on the web or in the Claude Desktop app, you will notice that each one carries a short tag in the directory. That tag reads either Verified or Community, and these are the directory labels of the Plugins page. Accounts on Free, Pro, Max, and Ultra plans can see them now, whereas Team accounts get the page gradually from November 30, 2026, followed by Enterprise accounts.